The build of a design-system component library refuses to start because the project demands Node.js 24 and the agent's shell reports 22. A teammate proposes scripting a version manager into every run. Cloud sandboxes in Claude Managed Agents (beta), the Anthropic-managed Linux containers of `cloud` environments, already hold both versions. Node.js 22 is the default that the `node` command runs, and Node.js 24 is installed alongside it.

One command changes the current shell:

```bash
source use-node-24
```

The switch applies to the shell in which it is sourced, so the agent should run it in the same shell as the build. The library's choice of package manager needs no setup either, since npm, Yarn, pnpm and Bun are all pre-installed. A self-hosted sandbox offers only what its worker provides.